**Q: We have both the `/security-review` command and the GitHub action available in Claude Code. What's a sensible routine for using them?**

The recommended routine has three parts. First, developers run `/security-review` in a Claude Code session before committing significant changes. Second, the security review GitHub action, which automatically reviews pull requests when they are opened, gets configured for all repositories that contain production code. Third, consider adjusting the filtering rules, which the action applies to reduce false positives, so that they reflect your team's specific security requirements and the characteristics of your codebase. Alongside all three, keep your existing security practices and manual code reviews, since the automated reviews are a complement to them.